A fuzzy-matching function sits in the backend of a car-enthusiast site's owner's-manual assistant. The prompt asks the model to quote its source, and the function then hunts for that quote in the manual so the page can link to it. When the wording differs slightly, the link fails.

The citations feature of the Claude API removes the need for that search and is more reliable than prompting for sources. The API parses citations into structured response formats and extracts `cited_text`, the quoted passage, directly from the document. For that reason citations are guaranteed to contain valid pointers to the provided documents.

The developer sends the manual as a `document` block with `citations.enabled=true` to a supported model such as `claude-sonnet-5-6`, then builds links from each citation's location: a page number range for a PDF, or a character index range for plain text.